Five tool names remain once every name beginning with `load_` is set aside from a 17-tool list in the Claude marketplace. Two of the five start with `get_`, namely `get_ramp_categories` and `get_current_user`. The remaining three each start with a different word: `execute_query`, `clear_table` and `submit_feedback`. The list in question is on the marketplace page for Ramp.